Few things irritate a designer working late more than an app that forgets her dark screen and layout choices on every reload. Scenario 12 of the Canopy `BUILD_PLAN.md`, from the archived repository anthropics/riv2025-long-horizon-coding-agent-demo, requires the JIRA-like Canopy app to remember them.

In User Settings, switching the theme from Light to Dark must update the UI immediately. Three choices are then each tested with a page refresh: the dark theme must persist, the default project must auto-load, and a collapsed sidebar must stay collapsed. The date format preference is checked differently: after changing it, the tester navigates to issues and verifies that dates display in the new format. The scenario closes by switching back to Light and confirming a complete theme change.